**How to run `/employment-legal:investigation-memo`**

This how-to covers the investigation-memo skill of the Employment Counsel plugin (`employment-legal`), published in Anthropic's claude-for-legal GitHub repository. The skill turns an investigation log into a privileged investigation memo.

**1. Enter the command with the matter name.** The argument is the name of the matter, which replaces the bracketed placeholder:

```
/employment-legal:investigation-memo [matter name]
```

You use this same command for new memos and for revisions. If a memo already exists, running the command updates it.

**2. On a first draft, look for a warning about open sources.** When Claude is writing the memo for the first time, the skill instructs it to warn you if high-priority sources are still open on the checklist.

**3. On an update, read the changes first.** When a draft exists, the skill instructs Claude to show what changed before it rewrites the memo, so the account of the changes comes ahead of the new text.

**4. Check the marking.** The skill requires that all of its output carry this label:

```
PRIVILEGED AND CONFIDENTIAL — ATTORNEY WORK PRODUCT
```

The instruction says "all output," so it applies to a first draft and to an updated memo alike.

**5. Have a lawyer review the result.** According to the plugin's README, every output is a draft for attorney review rather than a legal conclusion, and a lawyer reviews, verifies and decides.